**A new paper posted another benchmark confirming something everyone already knew. Would Field monitor treat it as important?** I'm trying to predict what lands in our digest.

By the rule in its prompt, that paper is noise. The Field monitor quickstart for Claude Managed Agents closes its instructions with "Be ruthless about signal" and then defines the term through two contrasting examples. A paper that restates a known result with a new benchmark is noise. A blog post that says "we shipped this in prod and here's what broke" is signal.

Your paper matches the first example exactly. The wording sits in the Markdown body of `agent.md`, below the five numbered workflow steps.